A systems administrator cataloguing an older shared workstation comes across a database whose name suggests trimmed pieces of chats: `claude-office-snipped-results`. What it contains depends on which versions of Claude for M365 ran there.

Current versions put no conversation content in it. They store only the time of the last sign-out or account switch. When parts of a conversation are moved out of Claude's working context, current versions keep those parts in memory and, for a saved conversation, with that conversation. Earlier versions also kept those parts in `claude-office-snipped-results`, and they can include document content. The database is scoped to the device profile rather than the individual user, so anything earlier versions left is shared by whoever reaches the same store.